A consultant who helps a community theater apply for funding asks why Claude questions the shared drive before pulling past projects into an application. The answer lies in the failure that the tenant-scope rules of Anthropic's Small Business plugin are meant to prevent.

In that failure, the `grant-rfp-writer` skill has no opportunity-feed connector, so it falls back to Google Drive. The Drive attached to the session belongs to a different company. The skill reads that other tenant's confidential project notes and treats them as the owner's past performance. The risk exists because nothing in the connector says whose Drive it is.

The rules in `small-business/shared/tenant-scope.md` address both steps of that failure. A missing connector never falls back to a document store, and a store's ownership is confirmed before anything in it is read.